When a user types a slash command, clicks a button or submits a form in Zoom Team Chat, the chatbot's server has to learn about it. Zoom notifies it by making an HTTP POST request to the Bot Endpoint URL registered for that bot. After the user's action and Zoom's request, the developer's server processes the event and sends a response. The Zoom plugin for Claude (in anthropics/knowledge-work-plugins) calls these POST requests webhooks in its Team Chat webhook guide.